`org_security_control_attestation_updated` is an activity in the Claude Compliance API feed (`GET /v1/compliance/activities`) that tracks an organization's attestation for a security control, meaning an administrator's recorded statement of the control's status. It is logged when an administrator records, changes, renews or clears the attestation, and also when the attestation is ended automatically. The `control` string is the identifier of the security control that the attestation applies to, for example "oauth_conditional_access".